**How does the newsletter cleanup action in the email-agent demo find mail older than N days from several senders?**

It builds a Gmail query. In the email-agent demo of the claude-agent-sdk-demos repository (v2 Actions specification), the TypeScript handler for the `archive_old_newsletters` one-click action computes a cutoff from its `daysOld` parameter, formats the date, and searches:

```typescript
const cutoffDate = new Date();
cutoffDate.setDate(cutoffDate.getDate() - daysOld);
const dateStr = cutoffDate.toISOString().split('T')[0].replace(/-/g, '/');

const query = `(from:newsletter@techcrunch.com OR from:crew@morningbrew.com OR from:noreply@hackernewsletter.com) before:${dateStr}`;

const emails = await context.emailAPI.searchWithGmailQuery(query);
```

The formatting chain keeps the date part of the ISO string and swaps its hyphens for slashes. The three senders are joined with `OR` inside parentheses, and `before:` applies the cutoff. `searchWithGmailQuery`, on the handler's `context.emailAPI`, takes the query string and returns the matching emails.